**Reusing an OAuth app that was registered with a different callback**

The vendor behind a law office's document system doesn't let apps register themselves, so Tomás, the office's IT contractor, created an OAuth client there and copied its ID. He registered the redirect URI with `localhost` and a port of his own choosing. Now he is writing the `managedMcpServers` entry that adds the vendor's MCP server to Claude Desktop through an MDM or bootstrap configuration.

To make Claude Desktop use a client he owns, he sets `oauth.clientId` to that ID. By default the app receives sign-in at `http://127.0.0.1:53280/callback`, so a client registered differently needs extra keys: `oauth.callbackHost` when the redirect URI uses `localhost`, and `oauth.callbackPort` when it uses another port. Tomás changed both parts of the address, so he sets both. A client registered with the default URI needs neither key.